**`disabledBuiltinTools` and web search in Claude Desktop on 3P**

`disabledBuiltinTools` is the configuration key for removing web search entirely from Claude Desktop on third-party (3P): add `"WebSearch"` to it. The entry blocks the built-in web search tool (the bundled `websearch` server) as well as provider-side search, so it must not be combined with a built-in search setup. It is also unnecessary for switching backends. Once the built-in web search is configured, the app stops offering provider-side search on its own and routes the model's search calls to the built-in server.